A university's IT developer syncs staff Claude usage into a search index. Some chats are listed but yield no text. Separately, a cloud session saved in the index last month has vanished from listings, and fetching its messages fails.

The Claude Compliance API, whose content endpoints serve Claude Enterprise data, treats these two deletions differently. A chat that a user deletes in claude.ai remains in the list with `deleted_at` populated, but its content is unavailable. A deleted remote session, meaning a session in the cloud, drops out of the list entirely, and the messages endpoint answers 404 for it.

The sync needs two code paths. For chats, read `deleted_at` and skip the content fetch when it is set. For remote sessions, expect a 404 on a previously known session once it has been deleted. Content that must outlive deletion has to be exported during ingestion.